**Seeing which hosts a Claude Tag Bundle allows or blocks**

To find out which hosts a Claude Tag Bundle allows and which it blocks, send a `GET` request to the Bundle's `domains` path. The most recently created entries come first, sorted by `created_at`. This request is List Bundle Domains, part of the beta Claude Tag organization API.

```http
GET /v1/organizations/claude_tag/bundles/{bundle_id}/domains
```

When only one allow or block entry is needed, add its `domain_id` to the path. That request is called Get Bundle Domain.

```http
GET /v1/organizations/claude_tag/bundles/{bundle_id}/domains/{domain_id}
```